**Questions and Answers: Frontline Knowledge and Claude Code at Epic**

*Who uses Claude Code at Epic?*
Anthropic's customer Q&A with Epic, the healthcare technology company behind the MyChart patient software, reported that non-developers accounted for over half of the company's Claude Code usage.

*Why did Epic's R&D leader welcome that?*
Seth Hain, SVP of R&D, said, "The folks on the ground have the best ideas", so it is important that they have the opportunity to explore openly how AI works. Some of the most exciting things he had seen were non-developers applying tools like Claude Code to their own workflows.

*What did a non-developer actually build?*
A pharmacist at Epic came back with a full prototype of new pieces of functionality he wanted in MyChart. Hain said AI let him show the idea interactively instead of relying only on slides or written documentation. Colleagues opened it through a quick link and iterated on it together.

*How do Epic's developers gain frontline knowledge of their own?*
Through "immersion", a long-standing requirement. Developers go on-site in person and spend time at the elbow of clinicians and staff, learning each step of a workflow, where software fits, and where human interactions happen. Hain presented this as the first layer of trust in clinical AI: clinicians and health systems must trust that the vendor truly understands their needs.

*Where does the time to explore come from?*
From leaders, according to Hain. They need to use the tools every day and then extend time to their employees. Epic once turned a whole four-hour Friday afternoon meeting, attended by many of its development leads, into hands-on AI time so they would have an "aha moment" and a foundation for continuing to iterate.